During a storage migration, a university lab's systems administrator, Tomasz, learns that a teammate turned off trace delivery to their collector. He worries that the custom URL and the size limit were wiped and will have to be entered again.

They were kept. In the Anthropic Terraform provider's `anthropic_beta_telemetry_destinations` data source, the Boolean `items.traces.enabled` says whether a telemetry destination receives traces, and a destination whose `enabled` is false keeps its other settings.

Tomasz can confirm this by reading the destination's entry in `items`. If `traces.enabled` is false, the destination isn't receiving traces, and the neighbouring attributes `traces.content_mode`, `traces.endpoint_url` and `traces.max_content_bytes` show the settings it holds. In this data source `enabled` is read-only, so it tells him the current value and offers no way to change it.